`block.type == "tool_use"` is the check that picks out the calls to run when you handle tools manually with the Python SDK for the Claude Messages API:

```python
if response.stop_reason == "tool_use":
    for block in response.content:
        if block.type == "tool_use":
            result = execute_tool(block.name, block.input)
            # Return result to Claude for final response
```

`execute_tool` stands for your own function, and its result goes back to Claude. With Resumable Messages (beta) enabled on the request, the calls can be in earlier responses of the turn. Most implementations should use the tool runner, which automatically handles tool execution, result formatting, and conversation management.